Adding, editing or removing a memory inside a memory store, and redacting one of its versions, are all treated as updates to the store by AWS IAM on Claude Platform on AWS. That has two effects on deny policies. With `aws-external-anthropic:Create*` denied, `POST /v1/memory_stores/{id}/memories` still works. With `aws-external-anthropic:Delete*` denied, `DELETE /v1/memory_stores/{id}/memories/{id}` and `POST /v1/memory_stores/{id}/memory_versions/{id}/redact` still work. Those three routes, plus `POST /v1/memory_stores/{id}/memories/{id}` and `POST /v1/memory_stores/{id}`, are the five covered by `UpdateMemoryStore`.